**Q: Our naming convention puts the stage first: `prod-deployment.md`, `staging-environment.yaml`. I figured having the kind anywhere in the name is enough for `ant apply`. True?**

Not true. When the Anthropic CLI's `ant apply` (`ant` 2.18.0 or later) walks a directory for Claude Managed Agents resources, filename matching works only if the name is, or begins with, `agent`, `environment`, `memory_store` or `deployment`. The kind has to lead: `environment_staging.yaml` and `agent.md` match, while `staging-environment.yaml` doesn't. Either flip the names, or put the files directly in `environments/` and `deployments/`, where location identifies them.

Vaults are absent from that list. A filename never makes a vault, so a vault file outside `vaults/` needs `type: vault`.